The more systems are connected, the more value the tool delivers: that is the finding the venture capital firm Airtree reported after linking tools such as Affinity, Granola, Harmonic, Canva and Webflow to Claude Cowork. It is Airtree's own observation, voiced by Partner Jackie Vullinghs, whose words were that "Claude Cowork's value scales with the number of systems you connect it to."